**Does the audio recording example in the Zoom plugin's RTMS skill hold the audio in memory and save a WAV file named after the meeting when it ends?**

It does neither. The example, found in the partner-built Zoom plugin in anthropics/knowledge-work-plugins, streams PCM audio to disk as it arrives, through a stream opened with `fs.createWriteStream`. The file has a `.pcm` extension and takes its name from `payload.rtms_stream_id`, the stream ID in the webhook payload, so the path is `recordings/${streamId}.pcm`. The `client.onLeave` callback closes the file with `audioStream.end()` and logs where the recording was saved:

```javascript
const streamId = payload.rtms_stream_id;
const audioStream = fs.createWriteStream(`recordings/${streamId}.pcm`);

client.onLeave(() => {
  audioStream.end();
  console.log(`Recording saved: recordings/${streamId}.pcm`);
});
```